`onUserVideoStatusChanged`, as overridden in the delegate of the Zoom plugin's Windows Video SDK example, walks `userList` using `GetCount()` and `GetItem(i)`. It skips the local user returned by `getSessionInfo()->getMyself()` and reads each remaining user's status from `GetVideoPipe()->getVideoStatus()`. If `status.isOn` is true, it calls `SubscribeToUser(user)` on its `VideoCanvasManager`; otherwise it calls `UnsubscribeFromUser(user)`.

```cpp
void onUserVideoStatusChanged(IZoomVideoSDKVideoHelper* helper,
                               IVideoSDKVector<IZoomVideoSDKUser*>* userList) override {
    IZoomVideoSDKUser* myself = g_sdk->getSessionInfo()->getMyself();

    for (int i = 0; i < userList->GetCount(); i++) {
        IZoomVideoSDKUser* user = userList->GetItem(i);
        if (user == myself) continue;

        ZoomVideoSDKVideoStatus status = user->GetVideoPipe()->getVideoStatus();
        if (status.isOn) {
            m_videoManager->SubscribeToUser(user);
        } else {
            m_videoManager->UnsubscribeFromUser(user);
        }
    }
}
```